**Stopping writes and new attachments to a finished store**

Once a project's sessions have moved to a different memory store, the old one can be closed to further writes and barred from future sessions without being deleted. Claude Managed Agents memory stores (beta) offer this through the archive operation. Confirm the decision beforehand: an archived store stays archived, as no unarchive exists. The Python SDK call, where `store` is the store being retired:

```python
client.beta.memory_stores.archive(store.id)
```